**Our workers use different Claude API keys across workspaces. One creates a message thread and another picks it up by id, and we see `thread_not_found`. Isn't the id enough?**

The `id` alone isn't enough. A message thread (beta, Messages API) can't be continued from a different organization, workspace, user or service account than the one that created it. Such a continue request returns a 404 with `thread_not_found`, the same error as an expired thread, with no reason given.

Use the same API key and workspace for every request in a thread. On Claude Platform on AWS, use the same IAM role or user throughout. If a conversation has to move to another identity, have that worker send the full conversation in a new create request.